**Briefing: the Zoho PageSense connector on the Claude marketplace**

Zoho PageSense appears on the Claude marketplace as an MCP connector, meaning a server that supplies tools an AI assistant can call. The entry names it the Zoho PageSense MCP Server and offers an "Add to Claude" link. Its stated purpose, in the listing's words, is that it "lets AI assistants analyze and optimize website experiences using natural language." The longer description names a slightly different object and says the connector enables assistants to analyze and optimize website visitor behavior, again through natural language.

The listing describes two kinds of capability, one about obtaining insights and one about managing work.

On the insight side, the connector can reach five areas:

- experiments
- heatmaps
- funnels
- polls
- visitor analytics

On the management side, the connector can handle experiments and personalization workflows. This capability comes with a condition: the listing says it applies "with the required permissions." The purpose given for it is to improve website engagement and conversions, which is the listing's own statement of the aim.

Experiments are the one item that falls under both kinds of capability. The Zoho PageSense connector can access insights from them, and it can also manage them once the required permissions are in place. Heatmaps, funnels, polls and visitor analytics are named only as places insights come from, while personalization workflows are named only as something the connector can manage.